# Defects in a Claude Code plugin's manifest or location

A Claude Code plugin describes itself in a manifest file, `.claude-plugin/plugin.json`, and is listed in a marketplace, the catalog Claude Code installs plugins from. A defect in either place produces its own message.

When Claude Code fetches a plugin and then can't read the manifest, the wording identifies which check failed. `Plugin <name> has a corrupt manifest file`, followed by `JSON parse error:`, means the file isn't valid JSON. The variant `has an invalid manifest file`, followed by `Validation errors:`, means the JSON parses but doesn't satisfy the schema. A missing required field, for example, appears as `name: Invalid input`.

From the shell, `claude plugin install` wraps either failure in the prefix `Failed to install plugin "<name>@<marketplace>":` and exits with code 1. That prefix carries the plugin's real name. The name inside the manifest error itself can be a temporary directory name.

Only the author can repair a bad manifest, and the plugin stays uninstallable until they do. An author can reproduce the error, along with the offending path, by running this in the shell:

```shell
claude plugin validate <plugin-directory>
```

Everyone else should report the message to the marketplace owner.

A location defect surfaces differently. The **Errors** tab of the `/plugin` panel shows `Plugin directory not found at path: <path>` for an enabled plugin whose marketplace lists it by a relative path, such as `./plugins/my-plugin`, when no directory exists at that path inside the marketplace. The marketplace's maintainer either corrects the entry's `source` path or restores the folder. A user who doesn't maintain the marketplace reports the message to its owner.